The permits team at a planning department wants Claude linked to its case system, and no other team has a use for it. Kenji, the organization owner, doesn't want to add the link for everybody. The permits staff already form their own group in the department's directory.

Claude for Government lets him scope a connector to that group. Release 2026.08.26.1 added connector management to the Group configuration pages. There, tenant admins and organization owners can add connectors for one directory group or override the connectors that the group inherits.

Kenji can open the Group configuration page for the permits group and add the connector there. If an inherited connector doesn't suit that team, he can override it on the same page. With that release, these changes began appearing as new activity types in the Compliance API feed, so any script of his that reads the feed may encounter them.